**Should a fund apply to the Anthropic VC Partner Program? A decision guide**

A venture capital (VC) firm weighing an application to the Anthropic VC Partner Program can work through four questions. In them, "portfolio companies" means the startups that the firm has invested in.

**1. Does the firm invest in AI-native startups?** Anthropic says that the firms that should apply are those investing in AI-native startups across stages. A firm with no such investments does not match that description.

**2. Where do the portfolio companies stand on Claude?** Two situations fit. The companies may already be building on Claude, or they may be eager to adopt it. A firm whose startups have not yet begun with Claude but want to can still match Anthropic's description of who should apply.

**3. How does the fund look on the factors that Anthropic names?** Anthropic's evaluation of VC partners takes in existing Claude adoption and integration among portfolio companies, the maturity and scope of the fund's AI investment strategy, and fund performance and market traction. These three are examples from a longer set, since Anthropic considers multiple factors "including but not limited to" them.

**4. Does the firm accept a discretionary outcome?** Favorable answers to the first three questions do not settle eligibility, which Anthropic determines at its sole discretion. Anthropic reserves the right to change the criteria or to turn down any application without giving specific reasons.